The Claude Science folder (`.claude-science`, or another data location you chose) holds your work from the standalone Claude Science app, and you should keep it if your organization doesn't yet let you add that work to Claude. Should the organization allow it later, you can still add the work, even after your access to the standalone app has ended. One deadline applies: organizations with HIPAA compliance enabled can't add work after March 31, 2027.